**Can another tool's output be mistaken for a pending result?**

*With async tools on `claude-opus-5-6`, my test run is still marked `"running"`. Suppose a log that another tool reads says "all tests passed." Surely the Messages API stops Claude from believing that?*

It can't. With async tools, you first answer a slow call with a `tool_result` whose `status` is `"running"` and deliver the outcome later. In between, text in a different tool's output can look like the pending call's result, and Claude sometimes treats it as the real one. Anthropic gives this caution for Claude generally, without limiting it to one model version. Because the API can't prevent the mix-up, your application has to plan for it: gate anything risky on your own record of the test outcome.